**Zoom webinar reports follow the same layout as meeting reports, just under a different path, right?**

Yes. In the Zoom Meetings API, as inventoried by the Zoom plugin for Claude in anthropics/knowledge-work-plugins, per-webinar reports mirror the per-meeting ones. Where meetings use `/report/meetings/{meetingId}`, webinars use `GET /report/webinars/{webinarId}`, which returns the webinar detail report under the operation ID `reportWebinarDetails`. The same four subpaths hang off it: `/participants` is `reportWebinarParticipants`, `/polls` is `reportWebinarPolls`, `/qa` is `reportWebinarQA`, and `/survey` is `reportWebinarSurvey`. Each of these is a GET request against the base URL `https://api.zoom.us/v2`.